**Refused requests shortly after a customer tops up**

A customer may buy credit and still see its Claude feature fail on a platform for a while, because a new purchase can need some time before it takes effect. The original refusals can happen whenever the customer's Claude Console account holds nothing that is able to pay, and some promotional credits don't qualify. Platforms should expect both the refusals and the delay when they offer Anthropic's linked billing, the beta feature that bills linked customer organizations directly.